**A friend told me the CarGurus plugin in Claude shows safety info and who the dealer is, along with the pictures. Is she right? I'd like to see all that before I drive out anywhere.**

She is right. After a search turns up matching vehicles, the CarGurus plugin for Claude lets you explore those listings with four kinds of information: high-quality photos, full vehicle specifications, safety information and dealer details. The photos show the car, the specifications and safety information describe it, and the dealer details cover the seller. This is how the plugin's listing in the Claude marketplace describes what accompanies the matching results when you look for a new or used car.